**The laptop lid closed during a drawing review**

An architect shuts her laptop while a desktop app's agent checks four hundred floor plans. When she opens it again, the app reconnects and shows nothing about what happened in between. The developer looks for a call that returns the current jobs.

Claude Managed Agents (beta) has no endpoint that lists workflow runs, the background multi-agent jobs that an agent starts. The event stream doesn't fill the gap either: a new connection delivers only events emitted after it opened.

State has to be rebuilt by listing the session's events. Set a `types` filter with one entry for each event type, such as `workflow_run.created` and `workflow_run.status_ended`; in curl the parameter is `types[]`, and in the CLI it is `--type`. Pass each response's `next_page` as `page` on the following request, and stop when `next_page` is `null` (`None` in Python) or missing.